**Decision guide: does Hermoso Ad Research fit the task?**

Hermoso Ad Research, a Claude marketplace plugin, is meant for researching ads and posts that already work in a market. Four questions show whether it matches a given job.

**Is the job research?** The plugin is read-only, so it suits work that consists of looking things up and analyzing them. It is described as applying to any market.

**Where is the content?** For organic material, meaning posts that are not paid ads, the search covers TikTok, Instagram, YouTube, Reddit and Threads. A team that wants to see unpaid YouTube videos or Instagram posts on a topic is within that coverage.

**What kind of analysis is needed?** Two capabilities apply to an individual ad. The plugin can break down a video ad, and it can check ad copy, the wording of an ad, for policy problems. The rules used in that check are Meta's advertising standards, and no other platform's standards are listed for it.

**Who writes the results?** An AI model run by Hermoso AI writes five kinds of output: competitor lists, teardowns, research summaries, video breakdowns and policy verdicts. A policy verdict is the result of checking copy against the standards, and its author is that model. Anyone quoting a research summary or teardown from the plugin is likewise quoting text that Hermoso AI's model produced.

One prerequisite applies whatever the answers are: the plugin needs a Hermoso account, and starting one is free.